Owen's command-line assistant calls Claude through Amazon Bedrock and receives the reply in pieces, but his terminal shows whole event structures when he wants only the words. He needs to know where inside each piece the text lives.

With Bedrock's `converse_stream` function, the generated chunk sits at `event["contentBlockDelta"]["delta"]["text"]`: the `contentBlockDelta` event holds a `delta`, and the `delta` holds the `text`. The stream also yields other event types, such as `messageStart` and `metadata`, so the Python code should filter first with `if "contentBlockDelta" in event:` and read that path only when the check passes.

```python
response = client.converse_stream(messages=messages, modelId=model_id)

for event in response["stream"]:
    if "contentBlockDelta" in event:
        chunk = event["contentBlockDelta"]["delta"]["text"]
        print(chunk, end="")
```